**As a product manager, I'd expect the roadmap skill in Presentations & Slides Design - Automations.app to cover launch readiness too, not just timelines. Does it?**

Yes. The skill is called product-roadmap-deck, and the plugin's listing in the Claude marketplace gives it three kinds of slides: product strategy, roadmap and release-readiness. The listing says these slides come with dependencies, milestones, tradeoffs and "honest commitments." So a presentation on whether a release is ready falls inside the described scope of product-roadmap-deck, as does one that sets out product strategy. It sits among the 23 skills that Presentations & Slides Design - Automations.app offers, by its listing, for PowerPoint, Google Slides and other decks.